"Strong Execution and Management", "Differentiated Technology/Product" and "Large and Growing TAM" are sample headings for the arguments behind an investment thesis in an initiation report. Each argument is a titled pillar, and 2-3 further pillars can be added beyond these three when needed. The pillar approach and its sample titles belong to the Equity Research Initiation Report Template, included with the initiating-coverage skill in the equity-research plugin of Anthropic's anthropics/financial-services repository.